**Secret name conflicts when re-applying Claude apps gateway on AWS**

A name conflict on `terraform apply` can follow the teardown of a Claude apps gateway AWS deployment (anthropics/claude-code) that had `deletion_protection = true` or used an older copy of the module. Secrets Manager reserves a deleted secret's name for the default 30-day recovery window, and this module's secret names never change. Destroying with `deletion_protection = false` avoids the wait, as it sets `recovery_window_in_days = 0`. Otherwise, force the deletion before applying again:

```bash
aws secretsmanager delete-secret --secret-id <name> --force-delete-without-recovery
```

Run it once each for `gateway-postgres-url`, `gateway-jwt-secret` and `gateway-oidc-client-secret`.